**`query()` with `outputFormat`: error handling in the TypeScript Claude Agent SDK**

`query()` with `outputFormat: { type: "json_schema", schema }` requests schema-validated JSON, and its message loop belongs inside `try/catch`. On a message of type `"result"`, use the data only when the subtype is `success`, `is_error` is false, and `structured_output` exists. Give `error_max_structured_output_retries` its own branch, and treat everything else as an error or missing output.

```typescript
import { query } from "@anthropic-ai/claude-agent-sdk";

const schema = {
  type: "object",
  properties: { name: { type: "string" }, email: { type: "string" } },
  required: ["name"]
};

try {
  for await (const msg of query({
    prompt: "Extract contact info from the document",
    options: { outputFormat: { type: "json_schema", schema } }
  })) {
    if (msg.type === "result") {
      if (msg.subtype === "success" && !msg.is_error && msg.structured_output) {
        console.log(msg.structured_output);
      } else if (msg.subtype === "error_max_structured_output_retries") {
        console.error("Could not produce valid output");
      } else {
        console.error("Run ended with an error or without a structured output");
      }
    }
  }
} catch (error) {
  console.log(`Session ended with an error: ${error}`);
}
```